Fast facts, a financial snapshot, 3 charts, a valuation summary, the thesis and the risks all have to fit on the first page of an equity research initiation report built from Anthropic's template. That executive summary is drafted only once the full analysis is finished, even though readers see it first. The rule appears under "PAGE 1 IS CRITICAL" and "Executive Summary Last" in the usage notes of `report-template.md`, the initiating-coverage skill's template in the anthropics/financial-services repository.